**Q: I want our ten biggest-spending projects first. Do I have to ask for descending order explicitly?**

You don't. On the beta Claude API endpoint Get Project Usage (`GET /v1/organizations/analytics/projects`, Claude Enterprise plan, `read:analytics` scope), `order` is `asc` or `desc`, and its default depends on the sort field. It defaults to `asc` for the endpoint's sort column, `project_id`, and to `desc` when `order_by` names a metric, which gives a top-N ranking. `order` applies to `order_by`, or to the default sort field when `order_by` is omitted. Sorting by `estimated_overage_spend` requires `starting_date`.

```bash
curl -G https://api.anthropic.com/v1/organizations/analytics/projects \
    -d 'starting_date=2026-03-01' \
    -d 'order_by=estimated_overage_spend' \
    -d 'limit=10' \
    -H 'anthropic-version: 2026-10-21' \
    -H "Authorization: Bearer $ANTHROPIC_API_KEY"
```